Decoding a token from a courier company's dispatch assistant, a developer sees the workload's name and the audience, but nothing saying who issued it. The team's SPIRE setup has only ever served internal traffic.

Workload Identity Federation for the Claude API requires the `iss` claim, which the spec for JWT-SVIDs (SPIFFE's signed identity tokens) does not mandate. Anthropic matches `iss` against a registered federation issuer and fetches signing keys from that issuer's discovery document. In SPIRE, the Server's `jwt_issuer` setting becomes `iss` in every JWT-SVID issued.

Set it in `server.conf` to the public URL of the SPIRE OIDC Discovery Provider, the helper that publishes the signing keys:

```text
server {
    trust_domain = "prod.example.com"
    jwt_issuer   = "https://oidc-discovery.prod.example.com"
    # ...
}
```

Register that same URL with Anthropic as the federation issuer's `issuer_url`.